# How to structure push delivery for MCP Events in an SDK or server

Push is the delivery mode of the Model Context Protocol's Events extension in which a long-lived `events/stream` request delivers events as notifications. These steps follow SEP-3415 (created 2026-10-05, Final), a record of the accepted design. Check the current specification before shipping.

1. **Confirm that the deployment can hold connections.** Push brings low latency to stdio servers, local agents and HTTP clients that keep a stream open. It costs the server a connection per subscription, so a scale-to-zero or connection-capped deployment cannot offer it.

2. **Open one `events/stream` request per subscription.** Do not copy the Tasks extension, which adds a `taskIds` field to the `subscriptions/listen` filter to deliver `notifications/tasks`. Sharing a stream among push subscriptions would bring back per-entry error routing and partial failure.

3. **Store state against that request.** The arguments, cursor, `maxAgeMs` (the time floor on replay), confirmation, gap signal, heartbeat cursor and termination error all belong to one JSON-RPC request. As a result, adding or removing a subscription never forces a reopen of a stream that carries other notifications.

4. **Reuse existing `subscriptions/listen` machinery.** The events stream follows the same conventions so that SDKs can share code:
   - The confirmation comes first.
   - Every notification carries `io.modelcontextprotocol/subscriptionId`.
   - A graceful close ends with an empty result.

5. **Route the one exception correctly.** `notifications/events/list_changed` has no per-subscription state, so it rides on `subscriptions/listen`. No other Events notification does.